**Authenticating to Foundry without an API key (Python)**

An API key is one of two ways to authenticate the Anthropic Python SDK's Foundry client. A developer who wants enhanced security can sign in through Azure AD, also called Microsoft Entra, in its place. In that setup the `AnthropicFoundry` constructor receives no `api_key`. It still gets the Foundry resource name through `resource`, and it gets a token provider through the argument named `azure_ad_token_provider`.

```python
from anthropic import AnthropicFoundry
from azure.identity import DefaultAzureCredential
from azure.identity import get_bearer_token_provider

credential = DefaultAzureCredential()
token_provider = get_bearer_token_provider(credential, "https://ai.azure.com/.default")

client = AnthropicFoundry(azure_ad_token_provider=token_provider, resource="my-resource")
```